In SEP-2640, the Final-status Skills Extension proposal for the Model Context Protocol (MCP), created 2026-04-23, a skill's `name` is a label. It does not identify the skill. A skill is a directory containing at least a `SKILL.md` file of workflow instructions, and within one server it is identified by its `uri`, such as `skill://git-workflow/SKILL.md`. Across servers, the identity becomes a pair: the identity of the server plus that `uri`.